**I used to have FactSet connected in Claude for Excel. Now we go through Foundry and I can't find the connector directory to add it myself. Where did it move?**

It didn't move; there is no connector directory on that path. When the Claude Office add-ins connect through a third-party platform (Microsoft Foundry, Amazon Bedrock, Google Cloud Vertex AI, or an LLM gateway), connectors still work, but only as remote MCP (Model Context Protocol) servers that your admin configures. Users can't add their own.

This limit also covers members of an organization that manages the add-in from the Enterprise Admin Console. With a regular Claude account sign-in, connectors such as S&P and FactSet are available. For a data source you're missing, your admin is the person to ask.